**Q: Our ERP isn't supported by Claude for Manufacturing. Does Claude just start writing an integration?**

No. The `custom-connector` skill in Anthropic's Claude for Manufacturing plugin has Claude look for existing access first. Step 3 of its workflow works an access ladder, a ranked list of ways to reach a system, in this order: vendor MCP, community MCP, documented API, database access, Zapier, export. The skill's rule is "Do not build before checking what already exists," and its reason is that most of the time something does. A vendor may already publish an MCP server, which leaves nothing to build. The ladder's details are in `reference/access-ladder.md`, which the skill tells Claude to read at this step.